**Q: New login for Chat and Cowork unified? Do we have to redo SSO?**

No to both. The new unified Claude experience, which Enterprise admin settings call Chat and Cowork unified, adds no separate sign-in. Members sign in to Claude as members of your organization.

Your identity settings carry over unchanged. Single sign-on (SSO) through SAML or OIDC still applies, SCIM provisioning still applies, and so do your tenant restrictions. Turning on the unified experience, which brings chat and Cowork together on web, desktop, and mobile, doesn't change that identity configuration.